If your Python project calls Claude through the `InvokeModel` API on Amazon Bedrock's `bedrock-runtime` endpoint, the matching class in the Anthropic Python SDK is `AnthropicBedrock`. A project that works against the `bedrock-mantle` endpoint should import `AnthropicBedrockMantle` instead. Both classes are included in the base `anthropic` package, and either one requires the extra dependencies installed by this command:

```bash
pip install "anthropic[bedrock]"
```

For the `bedrock-runtime` path, the import is:

```python
from anthropic import AnthropicBedrock
```